A `tool_use` block in a Claude Messages API response is Claude's request that the application run a tool. When `claude-opus-5-6` needs one, its response ends with the tool call and holds no final answer yet. The application must supply a loop that runs each call and returns the result in a further request. Without that loop, the program stops at the first call and the user's question stays unanswered.